**Output style for a Skill's validation script**

The validation script bundled with an Agent Skill checks Claude's plan before execution, and its errors should be verbose and specific so that Claude can fix the issue. A model message looks like this:

```
Field 'signature_date' not found. Available fields: customer_name, order_total, signature_date_signed
```

The first part names the field that could not be found. The second part lists the field names that are available.